A name in an SDK or API may differ from one version to another, so a Zoom Video SDK iOS integration should have its current names checked before release. The places to check them are the docs or the raw docs. This caution about version drift appears in the Video SDK iOS runbook (`skills/video-sdk/ios/RUNBOOK.md`) of the partner-built Zoom plugin, found in Anthropic's knowledge-work-plugins GitHub repository.